With a wedding three days away, an event planner is using Claude Pro to rework seating charts and vendor emails when she runs out of usage for the session. Waiting out the clock would cost her the afternoon.

If she has a limit reset, she can use it now. On the Claude Pro plan, a limit reset brings the five-hour session limit or the weekly usage limits back to full. The condition matters: this option works only for a subscriber who has a reset to use. Without one, she can enable usage credits, which let Pro subscribers continue working with Claude beyond the plan's included usage limits. If the weekly limit is what stopped her, Settings > Usage shows when it next resets.